To make sure that a custom tool runs only with the real user's consent, a Claude Managed Agents client starts by removing credentials from any script's reach: no API key, no Claude API access token, no cloud credentials of a self-hosted worker. Some setups cannot achieve this. In those, the client writes down what its user answered ahead of sending the confirmation, then consults its own record and executes the tool only when the record says yes. That check guards `ask` calls, the calls that wait for approval, against a `user.tool_confirmation` that a script sent for itself.